Viktor granted the launcher service the right to create Jobs and then realized it could start any pod in that namespace, not only runners.

He is right: an account that can create Jobs can start any pod there. For Claude Code self-hosted runners behind the self-hosted Agent Proxy (public beta), the fix is to enforce the `restricted` Pod Security Standard on the runners' namespace. First he gives the runner's pod template its non-root settings. Then, from a shell with cluster access, he runs:

```bash
kubectl label --overwrite namespace claude-runners pod-security.kubernetes.io/enforce=restricted
```

If the Agent Proxy runs in the same cluster, Viktor also needs an admission policy that refuses pods in the runners' namespace that target the proxy's nodes. Without that policy, he runs the proxy on a VM or in another cluster.